**Finding the file that holds an option you picked in Claude Code's menu**

Three different files can receive a value that you selected from a menu in a Claude Code terminal session. An output style choice lands in the project's `.claude/settings.local.json`, so look there first for that option. Anything that counts as a global config option is written to `~/.claude.json`. The majority of choices end up in your user file, `~/.claude/settings.json`. This split is how the `/config` menu stores its changes, and Claude Code does the writing without any manual edit from you.